Session volumes on Kubernetes are 10 GiB each for self-hosted Claude Managed Agents, unless you change `sandbox.workspace.size`. Every run of a scheduled deployment (an agent started at set times) opens a new session, and the server doesn't archive that session once the run finishes, so its volume stays. At the 10 GiB size, an hourly schedule consumes another 240 GiB per day until you free the sessions' volumes.